**Worked example: a patent dispute with Claude for Legal**

Suppose an in-house attorney suspects that a competitor infringes a company patent. She uses the ip-legal and litigation-legal plugins from Anthropic's Claude for Legal repository and treats each output as a draft for her review.

She begins with `/ip-legal:infringement-triage`, which covers all four intellectual property rights. The similarly early-stage `/ip-legal:invention-intake` does not fit here, because it screens invention disclosures on a first pass for novelty, obviousness, §101 and bar dates.

Opening the matter with `/litigation-legal:matter-intake` writes matter.md and the history. `/litigation-legal:claim-chart` then builds an element chart, which it can do for a patent or a civil cause of action, and `/litigation-legal:chronology` assembles a chronology from sources and uploads.

For the demand letter, `/litigation-legal:demand-intake` collects parties, facts and leverage. `/litigation-legal:demand-draft` writes the letter with an FRE 408 (Federal Rule of Evidence 408) gate and .docx output. If the competitor sends its own demand, `/litigation-legal:demand-received` triages it with options and a portfolio cross-check.

She appends each dated event to the history with `/litigation-legal:matter-update` and prepares for a call with the deep briefing from `/litigation-legal:matter-briefing`. Should the dispute be litigated, `/litigation-legal:deposition-prep` outlines depositions around case theory, `/litigation-legal:privilege-log-review` gives a flagged first pass on the privilege log, and `/litigation-legal:brief-section-drafter` drafts brief sections in house style.

Across all her matters, `/litigation-legal:portfolio-status` shows risk, deadlines and stale matters. At the end, `/litigation-legal:matter-close` archives this one and retains the record.